A logistics company labels its Claude projects with accounting codes. An operations developer writes a cURL script to break spending down by code, pastes the same bracketed text into both the grouping and the filter, and isn't sure that it's right.

In the Usage and Cost Analytics API, project tag reporting (beta, header `analytics-usage-cost-2026-08-24`) has two different forms. A project tag is a key and value, here `cost_code` and `CC-4410`. A group-by value starts with `tags.` and returns one row for each value of the tag:

```
group_by[]=tags.claude_project[cost_code]
```

A filter starts with `tags[` and returns only usage with that value:

```
tags[claude_project][cost_code][]=CC-4410
```

The developer substitutes the company's own key and value but leaves `claude_project` exactly as written. The cURL command also needs the `-g` option, which makes cURL send the brackets as written.